Triaging findings across every Claude Security project in a workspace is a separate permission from opening those projects. It applies to members who already have "View all projects", and it excludes archived projects. The organization setting for it is called "Triage all projects". In the Claude Compliance API, a change to it is an entry of type `claude_security_triage_all_projects_enabled` within the `updates` array of a `ClaudeOrganizationSettingsUpdated` activity, listed by `GET /v1/compliance/activities`.